A tooling engineer's script prints only "failed" whenever a forced Claude logout doesn't go through, and the support team keeps asking him what went wrong. He has started guessing from the HTTP status.

He doesn't need to. A request refused by the Claude API's Sign Out User endpoint (`POST /v1/organizations/users/{user_id}/sign_out`, in beta for Claude Enterprise organizations, with the required header `anthropic-beta: admin-user-sign-out-2026-10-08`) returns a `400` or `403` error that says why. The specific code is at `error.details.error_code` in the response body:

- `400`: `cannot_sign_out_primary_owner`, `cannot_sign_out_self`, `organization_not_enrolled_in_beta`
- `403`: `cannot_sign_out_managed_member`, `cannot_sign_out_membership_admin`, `cannot_sign_out_owner`, `cannot_sign_out_privileged_member`, `sandbox_egress_restricted`

The endpoint can also return the Claude API's general HTTP errors, so the script needs a fallback branch. Logging the code and message gives the support team the reason.